The Firebase plugin for Claude Code comes with built-in prompts, which users can run in addition to writing their own natural-language requests. Its marketplace listing names these:

```
firebase:deploy
firebase:init
crashlytics:connect
```

The prompt `firebase:deploy` deploys resources, `firebase:init` sets up services, and `crashlytics:connect` gives access to crash data.